**Finance asked whether we pay for Claude calls whose JSON turns out unusable. What should I tell them?**

Tell them it's possible. Structured outputs in the Claude API make responses follow the JSON schema you send, and cases where Claude isn't able to match the schema are rare. When one does happen, the request might still be billed, so a cost model shouldn't treat every mismatch as free.

To spot these cases in your application, check the stop reason before parsing. On models later than Claude 5.5, a stop reason can tell you when a response doesn't match your schema. It also reveals responses that ended early because of a refusal or the token limit.